Sometimes the Anthropic account team makes the connection, and sometimes it begins in AWS. The account team handles it if your product serves Claude to your own customers on Claude in Microsoft Foundry: they link the Foundry organization, and you leave the Azure subscription alone. AWS is the starting point if the goal is zero data retention (ZDR) or Enterprise Frontier Safeguards (EFS) on Amazon Bedrock. These are the two cases that depart from the standard way of creating a linked cloud account, a cloud account proved to be yours.